A slow turn in the assistant-ui × Claude Managed Agents quickstart is not helped by sending the same message again, which just puts a duplicate in the queue. Leaving the page does not end the turn either: only the SSE connection is lost, work continues on the server, and the answer appears in the session's history on return. Interrupting the agent takes the composer's stop button, which sends the event `user.interrupt`.